**Q: I assumed that setting Monitor's timeout to 3600000 would give me a full hour of watching. Is that right?**

No. In the Python Claude Agent SDK, the `Monitor` tool's `timeout_ms` input accepts values up to 3600000 milliseconds, but the effective deadline never exceeds 1800000 milliseconds, which is 30 minutes. A request for an hour therefore gets at most half of that. If `timeout_ms` is omitted, the deadline defaults to 300000 milliseconds, or five minutes. The `timeoutMs` key in the tool's output reports the deadline that really applies.

While `timeout_ms` is optional, the input also takes a `description` string, a short label that appears in notifications:

```python
{
    "command": "./watch_queue.sh",
    "description": "Watch the job queue",
    "timeout_ms": 1800000,
}
```